**Memo to a colleague taking over our Claude Tag plugin automation**

You're inheriting the job that updates the plugins on our Claude Tag Bundles, so here is the background I wish I'd had. A Bundle gives Claude tools in the Slack channels and workspaces where it's attached, and it loads plugins (skills, hooks, MCP servers) into Claude's sessions. We manage it through the Claude Tag API, which is still in beta and limited to Claude Enterprise organizations.

There are two things to plan around. First, an API key is able to add code to Claude's sessions. Second, adding plugins isn't possible for some organizations, among them those that store data outside the US, so don't assume that a job like ours will work in every organization.

The first point deserves more detail. When a plugin joins a Bundle, its hooks and MCP servers execute in the sessions that use the Bundle. That is the real exposure behind `write:claude_tag`, and the recommended defense is to limit who holds a key with that scope.

Someone will probably ask you for a "reduced" Enterprise Admin API key that has `write:claude_tag` without `read:claude_tag` or `read:plugins`. Treat that request like any other request for write access. Those two read scopes cover reading a Bundle's plugins and finding our plugin IDs. A key that lacks them can still add a plugin.

When you want to know what a plugin update leaves behind, go to the Claude Tag Activity Feed events. A change to a Bundle's plugins records an event, and it's listed there.

One operational warning: an update can end a running session in a channel that uses the Bundle and start a new one in its place.